**Q: How can agents change a system's behavior in Temper without a CI run?**

The behavior is stored as data. Temper is Datadog's kernel for verifying and deploying agent-written specifications, and it represents an application's state machine as a transition table. Sesh Nalla, VP of engineering at Datadog, explained it this way: "The transition table is data, not spaghetti control flow buried in service methods. Agents can change it dynamically, with safety, and hot-reload it without going through CI." CI is continuous integration, and hot-reloading means loading the changed table into the running system. Nalla contrasts this with normal CRUD apps, where the state machine is implicit in the codebase.